**Q: We get a steady stream of user feedback and I'd like Claude Code to handle it unattended. Which features would I need to combine?**

In its June 30, 2026 loops article, the Claude Code team described a proactive loop (one with no human involved in real time) for incoming feedback, composed of four pieces:

1. `/schedule`, in research preview at that date, runs a routine that checks for new reports.
2. `/goal` defines what done looks like, and skills document how to verify it.
3. Dynamic workflows, also in research preview then, orchestrate agents that triage each report, fix it, and review the fix.
4. Auto mode lets the routine run without stopping to ask for permission.